**Resource tools in the Retool plugin for Claude**

The Retool plugin for Claude, which links Claude to a Retool workspace, has four tools for resources. Its Claude marketplace listing names them as follows:

```
retool_list_resources
retool_get_resource
retool_get_resource_typescript_definitions
retool_execute_resource_typescript
```

The first two follow the list and get pattern found across the plugin's tool names. The other two mention TypeScript, one with a name about getting definitions and one with a name about executing.